**Does an instruction added later count for less?**

An instruction that arrives midway through a Claude conversation has no less authority than one given at the outset, provided it is sent as a mid-conversation system message. On models that support it, this is a `"role": "system"` entry placed in `messages` right after a user turn. Timing is therefore the basis for choosing. A rule that must be in force from turn one belongs in the Messages API's top-level field, which is called `system`, or `system_` for Ruby developers and `System` for those working in C# or Go.